**From model output to score**

After a Claude model produces an output for an eval case, something has to convert that output into a score. The conversion might compare the text with an expected string, execute a unit test, examine the final state of an environment that an agent worked in, or hand the output to another language model acting as judge. Whichever method is used, the function that performs this output-to-score step is called the grader.